`bash` is among the tools that come with `agent_toolset_20260401`, the built-in toolset in Claude Managed Agents (beta `managed-agents-2026-04-01`). It can be switched off individually when the agent is created through `POST /v1/agents`. Doing so means adding an object for it to the toolset's `configs` array, where per-tool settings are kept. Here it stands next to the two web tools, which stay off unless the job as described needs the web:

```json
"configs": [
  { "name": "bash", "enabled": false },
  { "name": "web_fetch", "enabled": false },
  { "name": "web_search", "enabled": false }
]
```